`GET /v1/organizations/usage_report/messages`, the Admin API's legacy usage report, is available on Claude Models on Google Cloud (Anthropic managed), and so are the beta usage and cost analytics endpoints. Calls to them use the organization-level base URL and Google Cloud credentials. The caller holds `roles/claude.admin`, since no other predefined role grants the permissions these endpoints need. The legacy cost report has no counterpart on this platform.